A contractor on a web agency's project opens a pull request that relaxes the repository's approval rules, and it merges with nobody else involved. The agency's tech lead, Bram, thought edits to that file always needed a second set of eyes.

In Claude Approvals, the policy file that defines who must approve GitHub pull requests is a protected file. A pull request that changes it can need a person with write access. That person can be the pull request's own author, though, and a machine user, an account that a script or agent drives, counts as a person.

To ask for someone else, Bram can enforce a root policy rule with `paths: ["**"]` whose seat (a required approval) excludes known authors and the automation account, and require the **Claude Approvals** check:

```yaml
seats: [{ count: 1, from: [humans, "!pr/authors", "!acme-ci"] }]
```

A repository rule can replace organization policy rules that lack `nested: inherit`.